A credit analyst at a regional bank already trusts S&P Global's numbers and wants an AI assistant to work from them when she researches companies and drafts documents. She wonders whether anyone has already packaged that combination.

The S&P Global Plugin does this. It is a partner-built plugin kept in Anthropic's `anthropics/financial-services` GitHub repository, under `plugins/partner-built/spglobal`. Its README says the plugin brings S&P Global's financial data and analytics directly into an AI workflow through a set of pre-built skills, which are markdown files that an AI model loads as context. The intended users are financial professionals who want AI-assisted research, analysis and document generation grounded in what the README calls "authoritative S&P Global data." She will need an S&P Global data subscription, and the README tells users to always verify LLM-generated outputs for correctness.